**We're building handling for requests that Claude rejects after a history edit. Can the probe trigger the hard failure instead of a dropped block?**

Yes, add `--mode error` to the self-test:

```text
python3 shared/preserved-thinking-migration/drop_block_probe.py --self-test --model <the target model id> --yes --mode error
```

On preserved-thinking models like Claude Opus 5.5, editing history before a `thinking` block either loses the reasoning after the edit point (`drop_block`) or fails the request (`error`). This flag tests the second path. The replay with the changed first user message is expected to return a 400 where the plain self-test shows a `thinking_dropped` entry. The run makes three short requests billed at normal rates. Use a test key, never production traffic.